Lena's project-tracking Model Context Protocol (MCP) server refuses a signed-in app that tries an action its token does not cover. The refusal carries no detail, so the app cannot tell which permission to ask for.

A scope challenge solves this. In the MCP authorization specification (version 2026-07-28, HTTP-based transports), when a client makes a runtime request with a token whose scope (its set of permissions) is insufficient, the server SHOULD respond with `HTTP 403 Forbidden`, per RFC 6750 Section 3.1. It SHOULD also send a `WWW-Authenticate` header using the `Bearer` scheme with these parameters:

- `error="insufficient_scope"` names the type of failure.
- `scope="required_scope1 required_scope2"` gives the minimum scopes the operation needs.
- `resource_metadata` holds the URI of the Protected Resource Metadata document, for consistency with 401 responses.
- `error_description` is an optional explanation for humans.

Lena adds the header so that clients can read which scopes to request.